**Q: What's the threat model behind Anthropic's security controls for AI-written code?**

Jason Clinton, Anthropic's Deputy CISO, names three specific threats in his July 21, 2026 article "How Anthropic secures its AI-native software development lifecycle." The first is a compromised or prompt-injected agent introducing a malicious change. The second is supply-chain and dependency poisoning that an agent ingests as trusted input. The third is the more familiar classes of application vulnerability, now arriving at higher volume. According to Clinton, every control that the article describes maps to at least one of these three threats.